How much output room does a recap need? An auction-house cataloguing tool on Claude Opus 5.6 discusses hundreds of lots per session, and its developer must choose a number for the call that condenses the chat.

That call is on-demand compaction, a Claude API beta. Its `max_tokens` covers the whole call, thinking included, and reaching it means no summary is returned. Claude Opus 5.6 writes long summaries, so the limit should be 16,000 or more:

```python
import anthropic

client = anthropic.Anthropic()

summary = client.beta.messages.create(
    model="claude-opus-5-6",
    max_tokens=16000,
    system=SYSTEM,
    betas=["compact-2026-09-04"],
    messages=history,
    compaction={"type": "summarize"},
)
```

Here `history` is the conversation so far and `SYSTEM` is its usual system prompt. If the tool runs Claude Opus 5.6 at the `xhigh` or `max` effort level for difficult attributions, 16,000 is below the recommendation. At those levels the limit should be at least 64,000, and the response should be streamed.